**Q: Our nested bootstrap response has always put the restart window at `bootstrap.relaunchEnforcementHours`. Is that still the place?**

That path is what Claude Desktop releases before 1.46388.1 read. In the nested response format that a bootstrap server can return, `bootstrap-config-v2`, the two timing keys are under `lifecycle`: `lifecycle.relaunchEnforcementHours` for the window before a required restart, and `lifecycle.configRecheckIntervalMinutes` for how often running apps check for a new response.

```json
{
  "lifecycle": {
    "relaunchEnforcementHours": 24,
    "configRecheckIntervalMinutes": 10
  }
}
```

Timing matters, because releases before 1.46388.1 don't read the `lifecycle` path. Move the value when your fleet updates. Servers that return the flat format have nothing to move, since the flat key name `relaunchEnforcementHours` is unchanged.